**Building an MCP server that holds no Claude credentials**

A developer may want a Model Context Protocol (MCP) server that uses text generated by Claude yet carries no API key and no direct language model integration. Leaving those pieces out keeps the server's complexity down. It is possible because the connected MCP client can call Claude when the server asks and pass the text back. The feature that provides this is sampling, and a server using it does without Claude credentials.